**After installing self-hosted Claude Managed Agents, I went looking for a separate dashboard service to deploy. What did I overlook?**

Nothing needs deploying. A self-hosted Claude Managed Agents server serves its own console, a webpage, at the same address as its API, and it does so by default. Point a browser at the address that your applications call and the console is there, though an administrator has to set up sign-in once before people can log in.

Keep it apart in your mind from the Claude Console at platform.claude.com, which is a different product. The console on your server displays only what is on that server.